**Server logging in MCP**

Server logging is one of the debugging tools for Model Context Protocol (MCP) servers, and it has two recommended forms. A server on the stdio transport can write structured logs to stderr (standard error). A server on any transport can send its logs through OpenTelemetry. A further mechanism, logging over the protocol itself with `notifications/message`, is deprecated as of MCP protocol version `2026-07-28`.